**Claude Code notifications still missing after terminal setup**

You have configured the terminal, yet Claude Code's desktop notification never shows up. One possible cause lies outside the terminal: the operating system may not have granted your terminal application notification permission, so look in the OS settings. The other applies to sessions inside tmux, which by default keeps desktop notifications from the outer terminal. The tmux option to enable, available in tmux 3.3 and later, is `allow-passthrough`. Add this line to `~/.tmux.conf`, reload with `tmux source-file ~/.tmux.conf`, then restart Claude Code:

```bash
set -g allow-passthrough on
```